**I added `Authorization` and `User-Agent` to the redact list, and now the Agent Proxy won't come up. What did I do wrong?**

Both names are refused. The self-hosted Agent Proxy won't start when `SELF_HOSTED_AGENT_PROXY_REDACT_HEADERS` includes a header that Anthropic's check reads or that frames the request. Examples are `User-Agent`, `Content-Type`, `Content-Length`, `Origin`, and method or path override headers. `Authorization` is refused as well; the proxy removes its value from every check already, so there is nothing to redact. Any name containing `*` has the same effect on startup. Remove those entries and restart the proxy.